**Q: Claude API rates for Fable 5.2? And is Mythos 5.2 different?**

Claude Fable 5.2 and Claude Mythos 5.2 have identical prices. In USD per million tokens (MTok), both cost:

- Base input: $8 / MTok
- Writes to the 5-minute prompt cache: $10 / MTok
- Writes to the 1-hour prompt cache: $16 / MTok
- Cache hits and refreshes (reading a cached prompt prefix): $0.20 / MTok
- Output: $40 / MTok

The $0.20 cache hit rate is 0.025x the base input price. As a worked example, one million uncached input tokens plus 100,000 output tokens comes to $8 + $4 = $12 on either model. Claude Mythos 5.2 has limited availability and is open only to organizations verified through Anthropic's verification programs.